**Choosing a mentor model whose tips users can read**

A chess-training site wants students to read the strategic hints that its analysis agent receives from a second model. The developer is picking that model.

In Claude Managed Agents (beta), the second model is the advisor, consulted mid-turn by the primary thread. Whether a client can read the advice is the advisor model's policy, and it mirrors the result variants of the Messages API advisor tool. An advisor that returns plaintext, such as Claude Opus 4.8, delivers readable text. One that returns redacted results, such as `claude-opus-5-6`, delivers this placeholder on every client surface:

```json
[{"type": "redacted"}]
```

The agent still reads the full advice server-side. For visible hints the site needs a plaintext advisor, but some agent models pair only with redacted-result advisors, so the advisor tool's model compatibility table decides what is possible. Policies can change without an API change. Amazon Bedrock has no advisor models.